**If we patch a vulnerability outside Claude Code, I take it someone has to go back into Claude Security and close the finding by hand?**

No, manual closing isn't needed for that. As of the October 21, 2026 release, Claude Security checks open findings (the vulnerabilities it has reported) against the code that changed and marks them fixed when the fix lands. This works whether your team fixed the issue in Claude Code or in a separate process. Anthropic's reasoning is that most fixes happen outside the tool that found the issue. Tracking also continues after a fix: if Claude Security finds the same issue again later, the finding reopens automatically.